After switching his university department's Claude for M365 manifest to its own Entra app registration, Dmitri notices that per-team AWS regions no longer apply, and his configuration server, which checks each token's audience, now sees a different value.

Both effects follow from `graph_client_id`. On a manifest with that key, every Microsoft Entra sign-in moves to your application, not only the Bedrock one. Extension attributes (per-user values stored in the directory) that were written for Anthropic's application no longer reach the add-in, so Dmitri configures them again on his own application, as directory extension attributes with optional ID token claims. His server is a bootstrap endpoint, the URL that returns per-user configuration. The token it receives now has his application ID as its audience, or the API that `entra_scope` names if he sets that key, so he updates the audience check to match.